**Q: I've written several custom tools for the Claude API, and each time I wrote a JSON schema plus the function behind it. Is the text editor tool the same amount of work?**

It is less work, because the full schema is already done. With an ordinary custom tool you write two things: the JSON schema that describes the tool to Claude, and the function implementation that runs when Claude uses it.

With the text editor tool, Claude already knows the schema, so you don't describe the file operations yourself. Your request carries only a small stub with a `type` and a `name` that match your model. The part that you write is the implementation: functions that handle Claude's requests to view files, replace text, create files and so on.